**Q: Before I let my team use the legal-builder-hub recommender, I'd like to know its limits. What won't it do?**

The related-skills-surfacer skill in the legal-builder-hub plugin, from Anthropic's claude-for-legal repository, lists three things that it does not do. It does not install anything; on a strong match it points to `/legal-builder-hub:skill-installer [name]` as the command to try the suggested community skill. It does not interrupt a task in progress, because surfacing happens at the end of a task, not in the middle. It also does not nag, which the skill defines as "One mention per skill, ever."